AI Fluency for pK-12 Train the Trainer, a Claude Academy course, sets three learning goals. By the end, a learner should see how the Train the Trainer kit connects to the course AI Fluency for pK-12 Educators, understand why educator voice belongs at the center of AI decisions, and know what the kit contains and how to use it to run a session of their own.